One create request can name the agent, name the environment, set async tools and mount an uploaded file, all together. For Managed Agents in the Anthropic Java SDK, those four settings are chained on a single `SessionCreateParams` builder and sent to `client.beta().sessions().create(...)`. The mount is the `.addResource(...)` step: it receives a `BetaManagedAgentsFileResourceParams` whose `fileId` comes from the upload and whose `mountPath` value, here `/data.csv`, is the location where the file is mounted.

```java
var mountedCsv = BetaManagedAgentsFileResourceParams.builder()
    .fileId(file.id())
    .mountPath("/data.csv")
    .build();

var params = SessionCreateParams.builder()
    .agent(agent.id())
    .environmentId(environment.id())
    .asyncTools(BetaManagedAgentsSessionAsyncToolsEnabledParams.builder().build())
    .addResource(mountedCsv)
    .build();

var session = client.beta().sessions().create(params);
```